**Q: Our Claude Code configuration leaves only an older Opus model available. I heard that a flagged request now gets tried on a different model and doesn't just end in a refusal. Is that accurate?**

It is, starting with Claude Code 2.1.314. That release changed flagged requests to retry on another model, not end in a refusal, when your configuration leaves only an older Opus model, or no Opus model at all. Three settings are named as able to create that situation: `ANTHROPIC_DEFAULT_OPUS_MODEL`, `availableModels` and `deniedModels`. If any one of them narrows the Opus choices to an older model or to none, a flagged request is retried on another model.